**Q: Quick check: if a request to the Zoom plugin's meeting-events webhook has a bad signature, it gets a 401 back?**

That's correct. In the "Meeting Details with Event Subscription" example from the Zoom plugin (anthropics/knowledge-work-plugins), the endpoint compares the `x-zm-signature` header with a signature it computes from the webhook secret. When the two differ, the server writes "Invalid webhook signature" to the error log and replies with HTTP status 401 and the body "Invalid signature". Because the code returns at that point, no meeting event handler runs for the request.

```javascript
if (!verifyWebhookSignature(req, WEBHOOK_SECRET)) {
  console.error('Invalid webhook signature');
  return res.status(401).send('Invalid signature');
}
```